**I just ran `dotnet new console` and have a blank `Program.cs`. What are the setup steps before I can talk to Claude?**

There are three. First, install the official Anthropic C# SDK from the project folder:

```bash
dotnet add package Anthropic
```

Second, import the `Anthropic` namespace. Third, create an `AnthropicClient`, the object that calls the Claude API:

```csharp
using Anthropic;

AnthropicClient client = new();
```

Created this way, the client picks up credentials from the environment: `ANTHROPIC_API_KEY`, `ANTHROPIC_AUTH_TOKEN`, or an `ant auth login` profile. Have one of those in place, and keep keys out of your code. From here, requests go through `client.Messages.Create`, whose types live in `Anthropic.Models.Messages`, and `dotnet run` starts the program.